**`Error` and `ErrorCode` in Anthropic Go SDK 2.6.0**

`Error` in the Anthropic Go SDK gained `Message`, `ErrorCode` and `Details` in version 2.6.0, released on 2026-11-04. That release also added `ErrorCode` constants to the client. On the API side, 2.6.0 added error details types and new error type values. One change unrelated to errors shipped with it: an `ids` filter for listing workspaces.